After finishing several lessons on negotiation, a freelance-relations manager at a publishing house knows the concepts but has never tried them on anyone. His first attempt could be with a real author, and nobody would tell him afterward what he did well or badly.

The listing for the Coursera connector in the Claude marketplace describes another route. It says users can "bridge theory to practice in a safe environment and receive structured feedback to accelerate skill mastery, all without leaving the chat." Three things in that claim concern the manager. He gets a safe setting in which to try what he studied, the feedback he receives is structured, and both happen within the Claude conversation. The connector links Claude to an organization's Coursera catalog and generates practice scenarios such as professional role plays.